**What do the nested geo and privacy settings on a workspace look like in the list response?**

The example response for the Claude API's List Workspaces endpoint (`GET /v1/organizations/workspaces`, beta organization API) shows two nested objects on the Workspace:

```json
{
  "data_residency": {
    "allowed_inference_geos": "unrestricted",
    "default_inference_geo": "global",
    "workspace_geo": "us"
  },
  "inference_data_privacy": {
    "human_review": { "type": "disabled" },
    "safeguards_storage": { "type": "internal" },
    "transcripts_storage": { "type": "internal" }
  }
}
```

In this sample, `data_residency` holds three string values: `allowed_inference_geos`, `default_inference_geo` and `workspace_geo`. Under `inference_data_privacy`, each of `human_review`, `safeguards_storage` and `transcripts_storage` is its own object with a `type` field. These values come from an example Workspace.